Automated Scheduling Emails is a Badger AI feature for reps who use the Badger Maps field sales platform. As Badger Maps describes it in the Badger Maps (Standard) listing in the Claude marketplace, Badger AI analyzes a rep's routes before the rep leaves for the field and sends targeted email blasts to prospects in the areas on those routes. The company says meetings are then already being set up around the rep's existing schedule by the time the rep is on the road.